**Q: MCP already had progress tokens. Didn't those cover status tracking before tasks were proposed?**

Only in one direction. As SEP-1686 (created 2025-10-20) described the Model Context Protocol (MCP) at that time, a tool call could be passed a progress token, which tied it into MCP's progress tracking so that the host application received status updates through notifications. The client could wait for those updates, but it had no way to explicitly ask for a tool call's status.

That gap left an ambiguous state. A tool call could be dropped on the server, and the client would not know whether a response or a notification would ever arrive. SEP-1686 proposed tasks, with a task ID for querying state, to address this.